**There's a feature I need, and I can't find it listed as supported or as unsupported for Anthropic-managed Claude on Google Cloud. What's my next step?**

Ask your Anthropic account representative. Claude Models on Google Cloud (Anthropic managed) is the Claude API, run by Anthropic and reached through your Google Cloud project. It supports the Messages API, the Models API, Claude Managed Agents and Claude Code. Its documentation lists the supported features and keeps a separate "Features not supported" list. When a feature appears in neither place, the representative can tell you whether it's available.

Model coverage is a separate question. To learn which models support a given feature, open that feature's page and look under **Availability**.